**Q: How do I change how much Claude Code does without asking me?**

Press Shift + Tab. That shortcut cycles through Claude Code's permission modes, which set how much oversight you keep while Claude works. Manual mode asks you each time Claude wants to edit a file or run a command. Auto-accept mode approves file edits and common filesystem commands like `mkdir`, `mv`, and `rm` automatically but still asks about other commands. Auto mode drops routine permission prompts and relies on a background safety check that screens most actions. Plan Mode, in which Claude researches and proposes a plan without editing your source files, is in the same Shift + Tab menu.